**Misspelled group names pass silently in the Claude apps gateway**

A clean startup does not prove that team routing is spelled correctly. The Claude apps gateway accepts a misspelled group without any warning, because it never validates group names against the identity provider. To route developers as intended, copy each name precisely as it arrives in the provider's groups claim, the one `match.groups` also uses, into the upstream's `groups` list in `gateway.yaml`. That list is available when all replicas run Claude Code v2.1.314 or newer.